**What does summarized thinking look like in a Claude stream, and when do I get it?**

With the thinking option `display: "summarized"`, the Claude Messages API puts a summary of the thinking in content block deltas of type `thinking_delta`. The summary text sits in the `thinking` field:

```json
{
  "type": "content_block_delta",
  "index": 0,
  "delta": {
    "type": "thinking_delta",
    "thinking": "Let me solve this step by step..."
  }
}
```

Timing depends on the model. Claude Opus 5.6 and Claude Sonnet 5.6 don't stream summaries while the thinking is under way. On those two models, a block's summary shows up only after that block's thinking has ended, and a block may not get a summary at all, so your code shouldn't depend on one arriving.